`CMA_MCP__ALLOWED_HOSTNAMES` takes precedence over `mcp.allowed_hostnames` in the self-hosted Claude Managed Agents settings file whenever the variable is set, and an empty value counts. If it is set, change it along with the file. Then restart your servers to finish enabling workload authorization grants (beta, per-agent OAuth tokens). Each server must log your `mcp.allowed_hostnames` list, `workload authorization grants are signed`, and `cma-server listening`.